A website builder wants an agent to restyle community-made themes, so its developer mounts a contributor's GitHub project and disables every tool that writes. She figures that looking at files is harmless.

On Claude Managed Agents (beta), files can become agent instructions through the `read` tool. An agent with `read` loads skills from a mounted GitHub repository's `.claude/skills` directory as instructions, and there is no review step. In a cloud environment, reading a file can also load `CLAUDE.md` and `AGENTS.md` files as instructions.

She should mount only repositories that she trusts. Any repository, package or archive that someone outside her team can write counts as untrusted input, which means checking which tools and credentials the agent holds while it reads that material. For the `CLAUDE.md` and `AGENTS.md` loading, the only off switch is disabling `read`.